The chemical-liability descriptors in Binder Gauntlet's back-tests count Asn-Gly, Asn-Ser, Asp-Gly, Asp-Ser, Asp-Pro, N-X-S/T sequons and N-terminal Gln, and report their total. They also record which Asn-Gly, Asn-Ser, Asp-Gly and Asp-Ser sites are exposed and which sit in the interface, and do the same for Met and Trp. The group ends with the cysteine count and the cysteines unpaired in the structure. Exposed means relative accessibility ≥ 0.20 in the binder alone.